# Questions and answers: installs, prompts and blocked sites in Claude Code 2.1.346

**Why does `claude` exit with status 126 after I install it with npm 12?**
That status appears when npm skips Claude Code's install script. Version 2.1.346 improved this case, and the error now includes the command that fixes it. The Claude Code README also notes that installation via npm is deprecated.

**My project installs the Agent SDK. Where should I run `npm ci`?**
Run it outside the sandbox, the restricted environment for commands. In 2.1.346 the sandbox on macOS and Linux began keeping Claude Code's own program read-only. Anthropic's advice covers projects that install either Claude Code or the Agent SDK, and it applies to updating that package as well as to `npm ci`.

**What was done about the macOS "access data from other apps" prompts?**
Home-folder searches were changed to cause fewer of them. Claude's built-in `rg` search tool now skips `~/Library/Containers` and `~/Library/Group Containers`. The changelog describes the result as fewer prompts.

**What happens in a cloud session when my network settings block a site?**
Since 2.1.346, Claude has two options there. It can use an allowed official source for the same thing, or it can ask you to allow the blocked site.

**Which of these changes depend on the operating system?**
The search change is for macOS, and the read-only rule covers macOS and Linux. The npm 12 and cloud session entries name no operating system.